A commercial lease comes back from the landlord's side covered in revisions. The tenant's lawyer asks Claude to respond to them, then faces a familiar problem: among all the changes in a long document, which ones are Claude's, and how does he decide on each?

Claude for Word, which brings Claude into Word, now handles this. A counterparty is the other side in a negotiation, and its markup is the set of revisions it made to the document. Claude for Word lists its edits to a counterparty's markup as tracked changes in one place. Tracked changes are recorded edits that can be kept or undone. With Claude's edits gathered in one list, the lawyer can go through them individually and accept or reject each one before the lease goes back to the landlord.